# Office hours: a serialized-fiction app moves to Claude Haiku 5.5

A developer brought in an app that writes story chapters through the Messages API. It had run on Claude Haiku 4.5, and four things bothered her after the switch to Claude Haiku 5.5.

She started with resuming. The app used to extend a cut-off chapter by placing the partial text in a final assistant turn, a technique called prefill, and Claude Haiku 5.5 rejected it. The mentor moved the partial text into a user message:

```text
Your previous response was interrupted and ended with [previous_response]. Continue from where you left off.
```

He added that her reminders about character names belong in the user turn too, and that the prefill she used to suppress "Here is your chapter" should become a system prompt line asking for a direct answer.

Her second complaint was empty chapters. The renderer displayed the first content block, and on Claude Haiku 5.5 that can be a thinking block with a `signature` and an empty `thinking` field. Selecting blocks by `type` fixed it. To see summarized reasoning as she had on Claude Haiku 4.5, she could send `thinking: {"type": "adaptive", "display": "summarized"}`.

Third, late chapters used more input than she expected. The mentor explained that Claude Haiku 5.5 retains thinking blocks from previous turns, whereas Claude Haiku 4.5 retains only the newest turn's, and he pointed her to thinking block clearing.

Finally she asked whether her per-chapter cost spreadsheet still held. It did not, because its counts came from Claude Haiku 4.5. She needed to count the prompts with `model` set to `claude-haiku-5-5` and use Claude Haiku 5.5's prices, including the higher ones for long prompts.